**Can I run Claude Managed Agents on my own laptop or server, and what actually runs there?**

Yes. Self-hosted Claude Managed Agents can be started on a single machine with Docker Compose, provided your organization has access to the release. The set of containers that Compose brings up, called the Compose stack, has three parts. The first is the server. The second is the server's PostgreSQL database. The third is a set of workers, which run each session in a sandbox container of its own, so an agent's tool calls execute in that session's container. After the stack is up, you can chat with an agent from your terminal and confirm that its tool calls ran in a sandbox container. This single-machine setup is intended for development, not for production.